**What should go in my `tool_result` for `code_execution`? I'm copying the pattern from my custom tools.**

Nothing, because you never construct a `tool_result` block for it. The code sandbox, web search and web fetch are use cases for server-executed tools on Claude Platform (`code_execution`, `web_search`, `web_fetch`), and Anthropic runs those operations. You enable the tool in your Claude API request, and the response includes `server_tool_use` blocks showing what ran and what came back. Your role is to read the results, not to produce them.

Execution is usually finished by the time the response arrives. The main exceptions are a paused loop (`stop_reason: "pause_turn"`) and a turn in which Claude also calls one of your client tools.